**Is per-user spend for Claude Tag really impossible to get?**

*A colleague told me Claude Tag only ever reports by channel, so there's no way to tell who's driving the cost. True?*

That holds for claude.ai, where Claude Tag spend is displayed per channel. It isn't the whole picture. If your organization is on a Claude Enterprise plan, the Analytics API lets you pull channel spend per Slack user, attributing Claude's channel work to individual people in Slack.

Attribution doesn't change who pays. Channel work still bills to the organization's usage balance and never to a user's seat. Without an Enterprise plan, you can still report by team: map each channel to one team or department and read the per-channel breakdown.